**I've assumed a battlecard from Claude is a one-time snapshot that goes stale. Is there any way to see how a competitor has shifted since last quarter?**

There is. Claude can track how a competitor's positioning changes quarter over quarter, which helps you anticipate their next moves and adjust your strategy. Ask it to compare your current intelligence with an earlier battlecard, the reference sheet your reps use against that competitor:

```
Compare our current DataGuard intelligence to the battlecard from Q2. What has changed in their positioning, and should we update our counter-messaging?
```

That prompt asks Claude for two things: what moved in DataGuard's positioning since Q2, and an assessment of whether the messages your reps use in response need revising.